**Turning Claude's answers into scores**

Once Claude has answered every sample question in a test set, those answers still need an objective measure of quality. Each question is passed along together with its answer and receives a number reflecting how good the answer is, typically between 1 and 10. The component that assigns these numbers is called the grader, and feeding the question-answer pairs into it is the fourth step of a typical prompt evaluation workflow.